In the tech, finance and medical sectors, classification accuracy reached 100%, while the overall figure across classification tasks was 94%. Anthropic reports these two numbers in a customer case study about workforce data that serves consulting firms, private equity firms and hedge funds. Both results were obtained using Claude in Amazon Bedrock, and the customer was Aura Intelligence, a small North American software company.